**Isn't the MCP Apps Working Group basically just Anthropic people?**

No, its members come from several organizations. The group, which maintains the official Model Context Protocol extension for interactive user interfaces, has three Leads, each serving an initial term: Ido Salomon of MCP-UI (GitHub `@idosal`), Liad Yosef of MCP-UI / Ora (`@liady`), and Olivier Chafik of Anthropic (`@ochafik`). Three more people hold the WG Member level: Anton Pidkuiko of Anthropic (`@antonpk1`), Max Stoiber of OpenAI (`@mstoiber-oai`), and Dominic Farolino of Google (`@domfarolino`). Of those six people, two are from Anthropic.